After an acquisition, Henrik was told that the new subsidiary's work in Claude must be kept entirely apart from the parent company's. He opened the controls for how long conversations are stored, thinking that an aggressive deletion schedule might achieve the same effect.

That is the wrong tool. In Claude Enterprise, retention determines how long conversation content is kept before deletion, and it applies across the entire organization. It answers a question about time, not about separation. When part of a company's data must be fully separated from the rest, the question is whether to set up a separate organization, which is a different rollout decision.

Henrik should route the requirement back to that separate-organization decision rather than trying to solve it with the retention window. He can then choose retention on its own terms, against the company's data-governance policy for this class of content.